The analysis agent template in the plugin-dev toolkit's `system-prompt-design.md`, published in Anthropic's `claude-plugins-official` repository, names three edge cases and tells the agent how to respond to each. They cover an analysis that finds nothing, one that finds too much, and code that the agent cannot read with confidence.

```markdown
**Edge Cases:**
- No issues found: Provide positive feedback and validation
- Too many issues: Group and prioritize top 10
- Unclear code: Request clarification rather than guessing
```